FutureHouse's Skarlinski argued that many scientific problems involving literature or many data sources are nonlinear. One must think of a subhypothesis, evaluate the quality of the information, and maybe run a different search afterward. "This process is fundamentally agentic. You can't do it with a linear workflow," Skarlinski said. FutureHouse's controlled studies found that removing the agentic step "statistically significantly decreases the output accuracy of questions" compared to its full agent system.